Backstory, the Claude marketplace plugin that connects Claude to a team's deal and account history, has five tools with "opportunity" in their names among the 18 it lists:

- `ask_sales_ai_about_opportunity`
- `get_opportunity_engaged_people`
- `get_opportunity_scorecard`
- `get_opportunity_status`
- `get_recent_opportunity_activity`

Four of these names begin with `get_`, and one begins with `ask_sales_ai_about_`.